Real-time policy enforcement, data leakage prevention, and compliance visibility over Claude interactions are available together in one Claude Compliance API integration from Cato Networks. The product is Cato AI Security, and its role is to audit, govern, and secure all interactions with Claude. The data the API exposes depends on the product: Claude Enterprise includes conversation content, whereas Claude Platform provides activity feed events but no prompts or model responses.